A mobile developer starts a Claude Code session on her workstation, then gets called to pick up her kids. The session is midway through a migration and will need her direction, and in the past she has simply left such work idle until evening. Remote Control solves this by letting her drive a running session from her phone or a browser. Claude keeps running on her own machine, in the CLI, Desktop, or VS Code, while she steers from the Claude mobile app or claude.ai/code. To set it up, she uses either of these:

```
claude remote-control
```

```
/remote-control
```

It is best for steering in-progress work from another device. Work that should run in the cloud is a job for Claude Code on the web.